The internal Slack message example in the brand-voice-enforcement skill of Tribe AI's Brand Voice plugin uses a fictional company. The generic version reminds the team to "please refer to" the brand guidelines document. The enforced version names two specific changes to the competitive positioning, says the updated document is pinned in #sales-enablement, and ends with "Questions? Tag me." Three voice attributes are annotated: Direct for the specific changes, Data-driven for concrete differentiators with numbers, and Approachable for a casual, helpful tone appropriate for Slack.